**`fetch_url()` in the fixed `WebScraper`**

`fetch_url()` is the worker method of the corrected Python `WebScraper` class that Claude Sonnet 4.6 (`claude-sonnet-4-6`) writes in the Claude Cookbook memory tool tutorial (May 22, 2025). It changes no shared state and returns a dict, whose keys depend on the outcome. The caller, `scrape_urls()`, separates failures from successes by testing `"error" in result`.

```python
def fetch_url(self, url: str) -> Dict[str, Any]:
    try:
        response = requests.get(url, timeout=5)
        response.raise_for_status()
        return {
            "url": url,
            "status": response.status_code,
            "content_length": len(response.content),
        }
    except requests.exceptions.RequestException as e:
        return {"url": url, "error": str(e)}
```